An outdated CLI has to be replaced before an `org:admin` sign-in to a Claude Console organization. On macOS, Linux or WSL, `curl -fsSL https://platform.claude.com/install/ant.sh | sh` installs the latest version, and macOS users can run `brew install anthropics/tap/ant` instead. To find out whether your installed copy of `ant` is behind, open https://github.com/anthropics/anthropic-cli/releases, read the newest release, and compare it with what `ant --version` prints.